From a notebook, a bioinformatics researcher wants to stand up a helper for her sequencing pipeline's GitHub project. She is unsure whether GitHub access takes a second call after the agent exists, or whether it replaces the standard tools.

Neither is the case. With the beta MCP connector in Claude Managed Agents, a Model Context Protocol (MCP) server is attached in the Python SDK call that creates the agent, and the built-in toolset sits beside the MCP toolset:

```python
agent = client.beta.agents.create(
    name="GitHub Assistant",
    model="claude-opus-5-6",
    mcp_servers=[
        {
            "type": "url",
            "name": "github",
            "url": "https://api.githubcopilot.com/mcp/",
        },
    ],
    tools=[
        {"type": "agent_toolset_20260401"},
        {"type": "mcp_toolset", "mcp_server_name": "github"},
    ],
)
```

`mcp_servers` declares the connection, and `mcp_server_name` must match its `name`. Credentials arrive at session creation through a vault, and MCP tool calls need user approval by default (`always_ask`). On Amazon Bedrock, that default differs and AgentCore Gateways replace server URLs.